An odd formatting preference has turned up in a marketing agent's saved notes, and Amara, who administers the deployment, wants to know which run of the agent put it there.

List Memory Versions on Amazon Bedrock, a beta endpoint of the Claude API, answers this through each version's `created_by` object, which says who made the change. When an agent wrote the version through a memory tool, the object has `type: "session_actor"`:

```json
{
  "session_id": "sesn_011CZkZAtmR3yMPDzynEDxu7",
  "session_thread_id": "sthr_011CZkZVWa6oJjw1rgXZpnBt",
  "tool_use_id": "sevt_011CZkZHLu7fYzm1hXNPeRjv",
  "type": "session_actor"
}
```

`session_id` (`sesn_...`) identifies the session, `session_thread_id` (`sthr_...`) the thread whose agent made the call, and `tool_use_id` (`sevt_...`) the call's `agent.tool_use` event. Query parameters with the same three names filter the list, so Amara can pass `session_id` to see the other versions that session's agent wrote in the store.